**Q: A colleague told me I need a beta header if I want Claude to reason between tool calls. Which header do I send for Claude Sonnet 5.5?**

None. The behavior you're describing is called interleaved thinking, and Claude Sonnet 5.5 (`claude-sonnet-5-5`) needs no beta header for it. With adaptive thinking enabled through `thinking={"type": "adaptive"}`, the model may think before its first tool request, and it may think again between tool calls after it reads the tool results.

The word "may" is deliberate: adaptive thinking can be skipped on easy requests at lower effort, so don't assume every turn contains a thinking block. When thinking blocks do appear, pass them back unchanged with the rest of the assistant content on each follow-up request.